**`client.beta.organization.external_storage.delete()` in Python**

This Anthropic Python SDK method deletes an External Storage, Anthropic's record of a customer-owned bucket in Enterprise Frontier Safeguards (beta), through the Claude Admin API. It works only for a record that no workspace has ever used, which means a status of `pending_configuration` or `available`. Deletion is immediate. The bucket and Anthropic's grants remain in your Google Cloud project.

```python
client = anthropic.Anthropic()

deleted = client.beta.organization.external_storage.delete(
    "estrg_01SDCCSbTxrXDpWc1phhtcfK"
)

print(f"id: {deleted.id}")
```